Feedback has convinced Noah that three message fields in the Model Context Protocol (MCP) extension he maintains need rework. The extension is in Beta, teams already use it, and he was going to merge each incompatible fix as it became ready.

SEP-3392 (Extension Lifecycle, created 2026-09-25) lets Extension Maintainers approve changes to a Beta extension without further Core Maintainer review, and it sets expectations for how. Extensions SHOULD prefer additive changes, such as new optional fields or capability flags, so Noah first checks whether one of those solves the problem. Breaking changes are allowed but SHOULD be infrequent and SHOULD be batched, which points to shipping the three together. He SHOULD announce them in the Working Group or Interest Group channel before merging. The changelog is mandatory: every breaking change MUST appear there with the revision that introduces it.